**An entry among Claude API invoices that isn't a charge**

While reviewing Claude API billing records in the Console, an Admin or Billing user may come across an item for a credit grant that has expired. No charge stands behind it. It shows up because the Console lists expired credit grants together with invoices, and the place where both are displayed is Invoice history.